Priya's code-review bot always began its work with the pull request's repository and a style-guide file already in place. She plans to run the bot's commands on her company's build servers and wonders whether both will still appear.

They won't appear automatically. The bot uses Claude Managed Agents (beta), where a cloud environment offers `file` and `github_repository` session resources, and Anthropic manages the mounting. A self-hosted sandbox, in which her own worker program executes the agent's bash and file tool calls, gives up both resource types.

Priya takes over those two tasks. She stages input files such as the style guide herself, and she is responsible for mounting her own GitHub repository. If tools don't have to run on her infrastructure, staying in a cloud environment keeps `file` and `github_repository` resources available.